Before every client call, an event planner downloads the contract, copies three email threads, screenshots her schedule and uploads the whole pile to Claude to get a briefing. The preparation takes longer than the call.

Her company's Claude Team plan includes connectors, which link Claude to workplace tools so that it can search them and retrieve context without manual uploads. The connectors cover Google Drive, Gmail, Google Calendar, GitHub, Microsoft 365 and Slack, reaching existing documents, emails, calendars and team communications. They come with Standard seats as well as Premium seats.

For her routine, she connects Claude to Google Drive for the contract, Gmail for the threads and Google Calendar for the schedule, then asks for the briefing directly. A developer colleague could connect GitHub and Slack for his own work.